**Q: External MCP on a HIPAA-ready Claude API org: blocked or allowed?**

Allowed, but with a coverage gap. External MCP is available to use on a HIPAA-ready API organization, yet sending data to third parties through it isn't covered under Anthropic's Business Associate Agreement (BAA). The responsibility sits with your side: administrators who enable it must ensure that their workforce uses it in compliance with applicable legal obligations. This puts External MCP in a different category from features such as the Batch API or Web Fetch, which are both uncovered and inaccessible to HIPAA-ready API users.